**Tool use parts: more than one per Claude message**

A tool use part is the piece of an assistant message in which Claude asks the application to run a tool. One message is not limited to one such part. As the Claude Academy course "Claude with Amazon Bedrock" explains, Claude can natively run multiple tools at the same time by returning several tool use parts in a single response, each requesting its own tool call. Some versions of Claude take advantage of this ability less often than a developer might wish.